An HVAC dispatch tool writes job summaries and charges each contractor's own Claude organization for them. Its developer wants a specific notice per refusal in place of one generic failure banner. Linked billing, part of Claude Platform OAuth (beta), returns codes suited to that. On the Claude API's `/v1/messages` endpoint, the code is in `error.details.error_code`. Four of the billing refusals are:

| Status | Code |
| --- | --- |
| `403` | `user_profile_not_billable` |
| `403` | `linked_billing_required` |
| `402` | `linked_organization_spend_limit_reached` |
| `402` | `linked_organization_billing_unavailable` |

`linked_billing_required` means Anthropic has limited the developer's own organization to billing customers. Because two codes share each of these statuses, the status alone can't pick the notice, so branch on the code as well. `/v1/chat/completions` doesn't send these codes; there the `402` errors look alike, and so do the `403` errors.